**Q: Will a routine in our Slack channel be able to pull from my email connector, since I've already allowed Claude to use it there?**

No. Routines, along with any other work that Claude starts on its own in a Slack channel, run with the channel's own access and never use your personal connectors. Personal connectors are the tools you add to your own claude.ai account, such as email or a calendar, and Claude Tag uses them only while working on a request you made yourself. Having allowed them for one of your own tasks doesn't extend them to work that Claude initiates. For a routine, what counts is the access the channel has.